**I usually keep four or five Claude Code terminals open on the same workstation. Does each need its own login, and will they fight over refreshing the token?**

Parallel Claude Code sessions on one machine share a saved login. They also coordinate its renewal, so only one process refreshes the token at a time.

That sharing is for sessions on a single machine. For a second machine, run `/login` there instead of copying the saved login over.

One version caveat applies. Before v2.1.211, waking the machine from sleep could make two sessions renew with the same token, which revoked the saved login and prompted all open sessions to log in again. You can see your version with `claude --version`.